An IT administrator gets a ticket from a designer who can't use Anthropic's design feature at work, although it is available on her personal Pro account. The company is on Claude's Enterprise plan, and he wants to know whether something is broken.

The difference matches the defaults that Anthropic announced. As of June 17, 2026, Claude Design was in beta on paid plans, with these settings:

- Pro, Max, Ultra and Team: on by default.
- Enterprise: off by default until an admin turns it on.

The designer's Pro account had Claude Design on without any action from her, while the company's Enterprise plan starts with it off. To resolve the ticket, an admin has to turn Claude Design on. He can also tell the designer that the feature was still in beta as of that date.